**The `_xlfn.` prefix**

`_xlfn.` is the prefix under which Excel stores the names of functions added after 2007; Excel's user interface hides it. Anthropic's xlsx skill lists six such functions that work in files written with the Python library openpyxl, provided the prefix is included:

```
_xlfn.TEXTJOIN
_xlfn.CONCAT
_xlfn.IFS
_xlfn.SWITCH
_xlfn.MAXIFS
_xlfn.MINIFS
```

The prefix has to be typed out because openpyxl copies a formula into the workbook's XML verbatim. Any of the six written bare yields `#NAME?`.